Marta maintains a monorepo whose shared Claude Code skills run shell commands as they load, written as `` !`<command>` `` in the skill's file. She wants her script to see each of these injected commands, even when a teammate works in `bypassPermissions` mode.

The `PreSkillShellCommand` hook event fits, because `PreToolUse` hooks don't fire for injected commands. Claude Code calls the hook after its permission check on injected commands, so Marta's script receives only the commands that passed that check. It also runs in `bypassPermissions` mode.

The event requires Claude Code v2.1.332 or later, since earlier versions run injected commands without calling the hook. After updating, she adds this to `.claude/settings.json` on macOS or Linux:

```json
{
  "hooks": {
    "PreSkillShellCommand": [
      {
        "matcher": "Bash|PowerShell",
        "hooks": [
          { "type": "command", "command": "${CLAUDE_PROJECT_DIR}/.claude/hooks/block-rm.sh", "args": [], "onFailure": "block" }
        ]
      }
    ]
  }
}
```